Memory store endpoints in Claude Managed Agents, a public beta, take one beta header: `agent-memory-2026-07-22`. A memory store is a workspace-scoped collection of small text documents that persists across sessions. The SDK sets this header automatically on every `client.beta.memory_stores.*` call, so Python code like the call below needs no header setup. Adding `managed-agents-2026-04-01` to such a request, so that both headers are sent, returns a 400.

```python
store = client.beta.memory_stores.create(
    name="User Preferences",
    description="Per-user preferences and project context.",
)
```